**How do I stop my agent from running `rm -rf /` through Bash? Python Agent SDK.**

Use a `PreToolUse` hook that inspects the Bash command and returns a deny decision. The decision goes inside `hookSpecificOutput`, with `hookEventName` set to `"PreToolUse"`, `permissionDecision` set to `"deny"`, and an explanation in `permissionDecisionReason`:

```python
async def validate_bash_command(input_data, tool_use_id, context):
    if input_data["tool_name"] == "Bash":
        command = input_data["tool_input"].get("command", "")
        if "rm -rf /" in command:
            return {
                "hookSpecificOutput": {
                    "hookEventName": "PreToolUse",
                    "permissionDecision": "deny",
                    "permissionDecisionReason": "Dangerous command blocked",
                }
            }
    return {}
```

Commands that don't contain that string fall through to `return {}`, which makes no decision. Register the function under `"PreToolUse"` in the `hooks` option of `ClaudeAgentOptions`, wrapped as `HookMatcher(matcher="Bash", hooks=[validate_bash_command])`.